Getting a complete full-stack web app normally involves setting up servers and databases. One connector in the Claude marketplace says it removes both steps: a plain-language description of the desired software is the input, and the finished app is hosted in one place. The building and shipping are done by Claude together with Caffeine, which its listing calls "an AI app builder for on-demand app creation."